**Comparing FHIR value sets across four resources**

A value set is the list of values that a FHIR field may take. Value sets are one of the topics of the `fhir-developer-skill` in Anthropic's experimental Claude for Healthcare plugin (anthropics/healthcare), along with FHIR R4 resource structures, required fields, OperationOutcome error handling, and the LOINC, SNOMED, RxNorm and ICD-10 coding systems. The table sets six of its lists side by side.

| Field | Values listed by the skill |
|---|---|
| `Encounter.status` | `planned`, `arrived`, `triaged`, `in-progress`, `onleave`, `finished`, `cancelled`, `entered-in-error`, `unknown` |
| `Condition.clinicalStatus` | `active`, `recurrence`, `relapse`, `inactive`, `remission`, `resolved` |
| `Condition.verificationStatus` | `unconfirmed`, `provisional`, `differential`, `confirmed`, `refuted`, `entered-in-error` |
| `MedicationRequest.status` | `active`, `on-hold`, `cancelled`, `completed`, `entered-in-error`, `stopped`, `draft`, `unknown` |
| `MedicationRequest.intent` | `proposal`, `plan`, `order`, `original-order`, `reflex-order`, `filler-order`, `instance-order`, `option` |
| `Bundle.type` | `document`, `message`, `transaction`, `transaction-response`, `batch`, `batch-response`, `history`, `searchset`, `collection` |

Similar words are not interchangeable between resources. An Encounter can be `finished`, a MedicationRequest `completed` and a Condition `resolved`, and each word appears in only one row. `active` belongs to both `Condition.clinicalStatus` and `MedicationRequest.status`, but not to `Encounter.status`. On Condition, `entered-in-error` is a verification status and is absent from the clinical statuses. Neither Condition list includes `unknown`. Spelling also differs: `onleave` has no hyphen, while `on-hold` has one.

`Encounter.class` is presented differently, as a set of common codes with display names: `AMB` is ambulatory (outpatient visits), `IMP` is inpatient encounter (hospital admissions), `EMER` is emergency (emergency department), and `VR` is virtual (telehealth).